Claude Fable 5.2 has the highest base price of the four latest Claude models: $8 per MTok of input and $40 per MTok of output, where MTok means one million tokens. Claude Opus 5.6 costs half of that, at $4 for input and $20 for output. Claude Sonnet 5.6 halves it again, to $2 and $10. Claude Haiku 5.5 is listed with starting prices, from $0.10 per input MTok and from $0.50 per output MTok.